**Most of our workload is Claude Managed Agents sessions, plus some plain Messages API calls. Does Claude Platform's OpenTelemetry tracing cover both, or do agents need their own wrapper code?**

Both are covered, and neither needs code changes. The Claude API can emit an OpenTelemetry span for each model request and for each tool use that it runs, which gives you traces of Messages API requests and of Managed Agents sessions.

Your part is configuration. Add a *destination*, which tells the API the OTLP endpoint of your observability platform and how to authenticate with it, and the spans are sent there. Delivered data is held by the service that you picked, outside Anthropic, and that service's retention and access controls govern it.